Checking a document against the made-up Acme Corporation's sample brand rules means looking for seven errors. Currency should show 2 decimal places and percentages 1, and dates should read "Month DD, YYYY". The logo belongs on the first page with its aspect ratio intact. Font families should not be mixed, colors should stay within the approved palette, and the blue should be Acme Blue #0066CC rather than a generic one. This list is titled "Common Mistakes to Avoid" in REFERENCE.md of the applying-brand-guidelines skill, in Anthropic's claude-cookbooks repository.